**Isn't Model Context Protocol basically about wiring one agent to one data source? I don't see it mattering for multi-agent setups.**

Anthropic argues close to the opposite. Its financial services guide to building autonomous AI agents says that "MCP's true power emerges when orchestrating multiple specialized agents into collaborative intelligence networks." Model Context Protocol (MCP) is Anthropic's open framework for connecting agents with external tools, applications and data sources, and the guide's view is that it shows its strength when several agents work together. Financial institutions, according to the guide, can create agent teams in which every member contributes a specific area of expertise.